Several adjustments that look harmless in the middle of a Claude API task cost the prompt cache. Moving to another model does, since each model has its own cache. So does toggling `speed`, revising the task budget, adding or modifying a structured-output format, or sending different `thinking` or top-level `effort` values. Every context-editing pass counts, as does dynamic content placed above a breakpoint. When the API drops a thinking block, the messages cache differs from that point on. All of these are called cache-breakers.